**Closing the loop: why Claude Code needs a check**

In Claude Code, Claude ends its work at the point where the work looks finished. Whether that appearance is accurate depends on what Claude can test it against. With nothing to run, the appearance is all Claude has, so the developer takes the place of the test suite, and each mistake stays in the code until the developer happens to spot it.

A check is anything Claude can run that comes back pass or fail. Given one, Claude completes the cycle unattended: it makes the change, runs the check, reads the output if something broke, fixes the problem and runs the check again.

The only requirement is that Claude can read the result. A test file qualifies, and so do a build's exit code, a linter, a script that diffs output against a fixture, and a browser screenshot placed beside the mockup. When a repository already has such a check, the command that runs it is the single most useful line in `CLAUDE.md`, the instruction file loaded into every session.

The lightest way to apply a check is a sentence in the prompt:

```text
run the auth tests after, and keep going until they pass
```

This needs no setup and suits any task. It is also the least strict option, since Claude decides for itself when it is satisfied.

That makes evidence important, here and with every stricter option. Ask for the command Claude ran along with its output, or for the screenshot. A bare "All tests pass" carries little information, and reading real output takes less time than rerunning the check. For a session nobody watched, that output is the only evidence there is.